An operations engineer for a bike-share support chatbot imported the setup that sends telemetry to her observability platform. The generated Terraform shows no request headers, and she fears that the platform's API key was dropped.

The key is still there. In the Anthropic Terraform provider, an imported `anthropic_beta_telemetry_destination` resource retains the request headers it sends to the observability platform, including that platform's API key. The generated configuration lacks `headers_wo`, the write-only argument for those headers, because the API never returns header values.

If she wants Terraform to manage the headers, she sets two arguments on the resource: `headers_wo`, and a new `headers_wo_version`. Both must go into the same apply.